A recruiter gets long, rambling messages from candidates and wants a button that pulls out the key details. Searching and labeling will not do it, because something has to read and interpret the text.

In Anthropic's Email Agent Demo, actions do AI-powered processing with `context.callAgent<ResultType>()`, a method of the `ActionContext` that each action handler receives. The call takes a `prompt` with the request. Three other fields are optional: `systemPrompt`, `tools` (for example `["Read", "WebSearch"]`) and `maxTokens`. The action-creator skill shows this form:

```typescript
const analysis = await context.callAgent<ResultType>({
  prompt: "Analyze this email and extract key info...",
  systemPrompt: "You are an expert at...",  // Optional
  tools: ["Read", "WebSearch"],              // Optional
  maxTokens: 2000                            // Optional
});
```

The recruiter's action would describe the wanted details in `prompt` and use `analysis` in its later steps.